A game studio asks its dialogue-writing vendor for a copy of a review item that carries the studio's name. The vendor's developer is about to export the whole record as a PDF and notices message IDs that look unfamiliar.

The record is a Safety Case from Enterprise Frontier Safeguards (EFS), which the vendor offers on top of the Claude API. Naming one customer's user profile does not limit a Safety Case to that customer: messages from other customers can be listed in it as well. Exporting it unchanged could show the studio messages that belong to other customers.

Before sharing, the vendor keeps only the messages that it sent with the studio's user profile and removes the rest. Ownership of each message is settled by looking up the message ID in the vendor's own log of message IDs.